**Q: Writing a shared Terraform module for three clouds. Can I treat the Anthropic provider's `workspace_id` as one required variable with one format?**

No, because both the requirement and the meaning change with `platform`.

On Claude Platform on AWS (`platform = "aws"`) and on Claude Models on Google Cloud (Anthropic managed, `platform = "google_cloud"`), `workspace_id` is required. It holds a workspace ID, which looks like `wrkspc_01AbCdEf23GhIj`.

Claude Managed Agents on Amazon Bedrock (`platform = "bedrock"`) reuses the argument for something else: the name of an Amazon Bedrock project. Valid values there are `default` or an ID that begins with `proj_`, such as `proj_01AbCdEf23GhIj`. You may also omit it, in which case the provider uses `default`. Validate your variable per platform, and allow it to be left out only for Bedrock.